**Keeping a conversation alive across restarts on Agent SDK 0.2.x**

A workflow that runs for a long time, or an application that restarts and must carry on an earlier conversation, needs a way back into that conversation. In the TypeScript Agent SDK's V2 session API, the way back was the session ID: an application that kept the ID from a prior interaction could use it later to continue. This capability was called session resume, and `unstable_v2_resumeSession` provided it. Version 0.3.142 removed the V2 API, which leaves 0.2.x as the last release line that includes it. The supported route today is `options.resume` on `query()`.